**Latency and cost when images alone fill the context**

Slow generation of output tokens makes a server-side summarization take far longer than dropping a batch of old screenshots, and this holds even if the two cost about the same in dollars. The gap is widest on lengthy tasks where screenshots by themselves would cross the summarization trigger. There, a cheap rollover at a fixed spacing also costs much less than a summary. That spacing, counted in images, is set by:

```python
cfg.image_prune_interval
```

This is the case in which the computer-use-best-practices README, from Anthropic's claude-quickstarts repository, says pruning wins.